# Questions and Answers on Writing MCP Tool Descriptions for Claude

**Can Claude work out a tool's behavior from its implementation?**
No. Claude can call the tools on an MCP server, but the code behind them is never visible to it. Its choice of tool, and of the values it passes, rests entirely on each tool's name, description, and inputs.

**How long should a description be?**
Anthropic's guide to defining tools recommends at least three or four sentences for each one. A single line such as "Search a customer's orders." states the job and nothing more.

**What should the other sentences say?**
Beyond the job itself, a description should tell Claude when the tool is the right choice, when another tool or no tool is better, and which limits apply that Claude can't see, such as information the tool doesn't return.

**How does a developer know which sentences are missing?**
Test the description against requests that people are likely to make. For a meeting-room tool named `find_available_rooms`, the request "Find me a room with a projector" shows that Claude might assume the returned rooms have projectors. The gap is closed by adding: "It returns each room's ID, name, and seat count but no equipment details." Every request that would force a guess earns a sentence of its own.

**Can a numeric input be kept within bounds?**
Yes. In the MCP Python SDK, the Pydantic `Field` that holds an input's description also accepts a minimum, `ge`, and a maximum, `le`. For an hour on a 24-hour clock:

```python
hour: Annotated[int, Field(ge=0, le=23, description="...")]
```

The limits appear in the tool definition that Claude reads, and any value outside 0 to 23 is rejected by the SDK.